# Questions and answers on `anthropic_federation_issuer`

The `anthropic_federation_issuer` data source in the Anthropic Terraform provider describes an external OIDC identity provider registered with an organization.

**What input does it need?**
One argument is required: `federation_issuer_id`, a String with the ID of the federation issuer. Attributes such as `id`, `name`, `issuer_url`, `jwks` and `poll_status` are all read-only.

**Does it show who changed the issuer?**
Yes. `created_by_actor_id`, `updated_by_actor_id` and `archived_by_actor_id` each hold the responsible actor's tagged ID, which begins with `user_` or `svac_`. The matching timestamps are `created_at`, `updated_at` and `archived_at`.

**How can replay protection be checked?**
The boolean `check_jti` tells whether the jwt-bearer exchange enforces single use of the JTI (the `jti` claim in a JSON Web Token) for this issuer's tokens. Its reach is limited to assertions that carry a `jti` claim. Tokens lacking the claim are accepted with no single-use enforcement.

**Where do the signing key details appear?**
They sit under `jwks`, short for JSON Web Key Set. The JWKS endpoint is in `jwks.explicit_url` as `url`. Inline JWK objects are in `jwks.inline` as `keys`, a String. In `jwks.discovery`, `discovery_base` is set when the discovery URL differs from `issuer_url`.

**Is a custom certificate authority visible?**
Both `jwks.discovery` and `jwks.explicit_url` include `ca_cert_pem`, an optional custom CA in PEM format for TLS verification of the JWKS fetch.